# Worked example: a model picker built on the Anthropic Java SDK

A developer is writing an internal Java tool that lists Claude models, shows what each one supports, and sends a test message. The task is to find the oldest Anthropic Java SDK version that covers each requirement.

**Requirement 1: offer three models.** Support for `claude-opus-5-5` came in 2.65.0 (2026-09-22), `claude-sonnet-5-5` in 2.66.0 (2026-09-28), and `claude-haiku-5-5` in 2.69.0 (2026-10-07). Running total: 2.69.0.

**Requirement 2: show and filter by lifecycle stage.** Version 2.69.0 added lifecycle stage fields and a filter to `/v1/models`, and put a `line` field on model objects. The total does not move.

**Requirement 3: show tool support.** Model capabilities gained web search and code execution support in 2.69.0 as well.

**Requirement 4: show every thinking type a model reports.** Two dates matter here. The value `disabled` joined the thinking types in model capabilities in 2.69.0. The `between_tools` thinking type itself was added in 2.66.0, but it was not among the thinking types in model capabilities until 2.73.0 (2026-10-15). Running total: 2.73.0.

**Requirement 5: let the test message set a speed and report cache diagnostics.** Version 2.73.0 added the `speed` parameter and `usage.speed` to Messages. Cache diagnostics had become generally available in 2.66.0 as `diagnostics` on `Message` and `MessageCreateParams`.

**Result.** Version 2.73.0 satisfies all five requirements. Without `between_tools` in the capabilities view and without `speed`, version 2.69.0 would be enough.